An engineering lead at a freight company has to estimate how much work it is to move a dispatch agent from the OpenAI Agents SDK to the Claude Agent SDK in Python. The agent has a dozen small functions that the model can call, and she wants to know where the code will grow and where it will shrink.

The growth is in the tools. Tool definitions in the Claude Agent SDK are explicit: the developer declares a schema for each tool, such as `{"category": str, "amount": float}`, and does not rely on type-hint introspection to produce one. The developer also drives the agent loop. Most ports from the OpenAI Agents SDK involve more boilerplate per tool and less boilerplate everywhere else, so her estimate should allow extra lines for each of the twelve tools and expect savings in the rest of the app.